The Claude for Small Business plugin works within the permissions a user already has in each connected tool. Claude reads what the user's account in that tool can read, and it cannot see data the user has no access to. This holds when skills such as /monday-brief, /close-month and /plan-payroll pull information from accounting, payments, CRM, calendar or email tools.